**The log rejects an option by name**

While upgrading the agents that triage bug reports for a mobile drawing app, an engineer sees startup fail with a message of this form:

```
'server' has invalid keys: {setting}
```

They try giving the option different values, with no effect.

The value isn't the problem. In self-hosted Claude Managed Agents, a message containing `has invalid keys` means that the release you are starting has no such setting at all. The `{setting}` part names the offending key.

Fixing it takes two moves: delete the setting that the message names, then run the same command again. On Kubernetes, look for it under `server.config` in the server values file, which is where settings are kept. The engineer removes the named key from that block and repeats the command that failed.